**Our security team won't open inbound ports. Does that rule out MCP tunnels in Claude Enterprise?**

It doesn't. The MCP tunnel stack, the set of components you deploy for an MCP tunnel in Claude Enterprise, needs no inbound firewall rules at all. Its network requirements are working DNS and a defined set of outbound connections. The tunnel client dials out to Anthropic's relay hostnames, the setup component calls `api.anthropic.com`, and the stack's proxy connects to your MCP servers. Installs and upgrades also reach out to a container registry, and cosign verification has its own outbound destinations. Your firewall request can therefore be limited to egress rules and name resolution for the cluster or host that runs the stack.